Priya, an IT administrator, has already capped her company's monthly Claude spending in Slack. Now the support team's channel is busier than the rest, and she wants to give that one channel its own ceiling and see how much it has used. She expects to hunt for a separate screen.

She doesn't need one. In Claude Tag, where Claude works in Slack channels, the per-channel limits and the per-channel spend breakdown sit on the same usage page as the organization's spend limit: `claude.ai/admin-settings/usage/claude-tag`. The spend limit caps how much of the organization's usage balance Claude Tag can use each month, and a per-channel limit adds a cap for a single channel. Some organizations can't open this page. For example, an admin whose role can't view billing is redirected to personal usage settings, and the page isn't available to organizations billing through a reseller.